**Q: Ramp builds for models a few months out, not today's. Right?**

That matches what Ramp CTO Rahul Sengottuvelu said in his Office Hours conversation with Boris Cherny, who created Claude Code at Anthropic. According to Sengottuvelu, Ramp had tried to build "for what comes 3 to 6 months down the line." His reason was timing: when a team is playing catch-up and building for what is available today, "it might already be too late by the time you ship." He hedged the point, saying this happens "sometimes" and that it "might" be too late, and he presented the 3 to 6 month horizon as something Ramp had tried to do.